Priya runs analytics for a regional grocery chain. Her manager has a rule: the team does not build its weekly reporting on features that are still labeled as beta. She had been watching two capabilities in Claude Data, one for reusing officially approved queries and one for letting coworkers see dashboard results through her connections, and she wanted to know whether that label still applied.

It does not. Anthropic's Claude changelog announced that certified queries and live sharing in Claude Data are out of beta and generally available. Certified queries are the official queries a data team has approved and certified so new dashboards can reuse them. Live sharing lets people in the organization who open a shared dashboard see results from the sharer's connections. Both are offered on Team and Enterprise plans, so Priya can tell her manager that the beta label is gone for each.